**Quiz with answers: counting requests in Claude meta-summarization (Python SDK)**

Meta-summarization summarizes a long legal text in chunks and then merges the chunk summaries. The questions use this part of Anthropic's Python example, where `summarize_document()` makes one Claude API request per text and `details_to_extract` lists the points to cover.

```python
def chunk_text(text, chunk_size=20000):
    return [text[i : i + chunk_size] for i in range(0, len(text), chunk_size)]

# inside summarize_long_document(text, details_to_extract,
#                                model="claude-opus-5-6", max_tokens=16000)
chunk_summaries = [
    summarize_document(chunk, details_to_extract, model=model, max_tokens=max_tokens)
    for chunk in chunk_text(text)
]
```

**1. An agreement has 130,000 characters. How many chunks result?**
Seven: six of 20,000 characters and one of 10,000. The unit is characters, so the token count plays no part in the split.

**2. How many requests does that agreement need, and with which settings?**
Eight: seven chunk calls and one final call that combines their summaries. With the defaults, all eight use Claude Opus 5.6 (`claude-opus-5-6`) and a `max_tokens` of 16000, because the combining call receives the same two values.

**3. If the agreement fits in Claude's context window, are the extra requests pointless?**
No. The technique isn't strictly necessary in that case, as with Anthropic's sample sublease PDF, yet the final summary often includes important details that a single-summary approach missed. It becomes essential once a document exceeds the context window or several related documents are summarized together.

**4. The firm has thousands of agreements. What keeps the total time reasonable?**
Sending API calls to Claude in parallel. A long document with many tokens might take up to a minute to summarize, which adds up across a large collection. Anthropic's rate limits determine the maximum number of calls that can run in parallel.